**Q: Our lab machine sits behind a strict firewall. Which hosts does IT need to open for it to connect to Claude Science?**

For a server, lab machine, or cluster connected to Claude Science (beta) as your own compute, allow outbound HTTPS to these four hosts:

```
api.anthropic.com
platform.claude.com
claude.ai
downloads.claude.ai
```

Installing packages on the machine takes additional sites, such as `pypi.org` and `cran.r-project.org`, so ask IT about those as well if you plan to install packages. When the firewall can't allow the needed sites, connect the machine over SSH instead.